A session's workspace volume on a self-hosted Claude Managed Agents server holds the files under `/workspace`, and its name follows the deployment type. Docker Compose calls it `<project>-ws-<session-id>`, and Kubernetes calls it `workspace-<sandbox-name>`. An operator who needs the files locates the volume under that name and mounts it read-only. Mounting isn't the only route: as long as the session's container or pod is running, the files can be copied straight out of it.